**Kanban boards in the Canopy build plan**

Canopy's build plan, kept in Anthropic's archived riv2025-long-horizon-coding-agent-demo repository, specifies Kanban boards for this JIRA-like project management app. Cards can be dragged and dropped between columns and dragged to reorder within a column. Columns have WIP (work-in-progress) limits with a visual warning. Quick filters cover assignee, type and priority, and swimlanes group cards by assignee, epic or priority. Multiple boards per project are marked in the plan as a future feature.